Before scheduling a migration away from an older Claude model, a developer needs two answers: whether the model is still supported, and what has been committed about its retirement. For Claude Opus 5, a legacy model that remains available, moving to Claude Opus 5.6 is worth considering, and those answers help with timing. Both come from the Model deprecations page (https://platform.claude.com/docs/en/about-claude/model-deprecations), which is not limited to Claude Opus 5 and covers the lifecycle of all Claude models.